**Why a new message gets a 400 error at the spending cap**

A developer who sends `user.message` to a Claude Managed Agents (beta) session that has reached its spend ceiling gets a 400 error back. The cause is the session budget: once the cost at public list rates is at or over the cap, the session refuses anything that would begin new work. Finishing off existing work is still possible. The client can confirm a tool call with `user.tool_confirmation`, return output with `user.tool_result` or `user.custom_tool_result`, or send `user.interrupt`. The error response names these four permitted event types.